**Q: Besides timeouts, what can end a Claude for Government login early? I got signed out of everything at once.**

Several things can, including these:

- You sign out one session from the **Sessions** tab in the web portal.
- You select **Sign out** in the page footer, which ends the session you are currently using.
- An administrator signs you out everywhere, which ends every session you have.
- Your agency moves you to another organization, which ends your existing sessions.
- An administrator deactivates your account or your organization, which immediately invalidates every session you have.

Losing all your sessions together matches the last three, which come from an administrator or your agency. The first two affect a single session.